**Q: I'm new to the Model Context Protocol community. Who does what, and who is in charge?**

MCP's technical governance is hierarchical, much like Python, PyTorch and other open source projects. It has four roles, listed here from the top:

| Role | Scope |
| - | - |
| Lead Maintainers (BDFL) | Final decision authority |
| Core Maintainers | Overall project direction |
| Maintainers | Working Groups, SDKs, components |
| Contributors | Issues, PRs, discussions |

Contributors file issues, open pull requests and join discussions. Maintainers drive components such as SDKs, documentation and Working Groups. Core Maintainers set the project's direction and oversee both maintainers and contributors. Lead Maintainers make the final call, and BDFL stands for Benevolent Dictator for Life.